**We've rewritten the same Agent Skill several times and it still fails evals. When do we give up, and what should we have tried first?**

Persistent failures across updates are the signal to deprecate an Agent Skill, so you may already be there. Before retiring it, confirm that your fixes matched the symptoms:

| Evaluation result | Action |
| --- | --- |
| Declining trigger accuracy | Update the Skill's description or instructions |
| Coexistence conflicts with other Skills | Consolidate overlapping Skills or narrow descriptions |
| Consistently low output quality | Rewrite instructions or add validation steps |
| Persistent failures across updates | Deprecate the Skill |

Trigger accuracy refers to whether the Skill activates on the right queries and stays inactive on unrelated ones. If the matching fixes were made and failures continued, deprecate.